Can a Claude Managed Agents session that already exists be pointed at a different vault, the store that holds its MCP (Model Context Protocol) server credentials? It cannot. The set of vaults is fixed by the create request, and `sessions.update()` does not change it, so decide which vaults are needed before the session is created. They are passed in the create-only field `vault_ids`, as in `{"agent": "agent_abc123", "environment_id": "env_abc123", "vault_ids": ["vlt_abc123"]}`.